# Zoom RTMS across Meetings, Webinars and Video SDK: a comparison

The `zoom-rtms` skill in the partner-built Zoom plugin (anthropics/knowledge-work-plugins on GitHub) describes how Zoom Realtime Media Streams (RTMS), Zoom's service for sending live media to a backend, is set up for three Zoom products. The differences are in the webhook event that starts the stream, the identifier in its payload, and the kind of app and credentials.

| | Zoom Meetings | Zoom Webinars | Zoom Video SDK |
|---|---|---|---|
| Start event | `meeting.rtms_started` | `webinar.rtms_started` | `session.rtms_started` |
| Payload identifier | `meeting_uuid` | `meeting_uuid` (not `webinar_uuid`) | `session_id` (not `meeting_uuid`) |
| App and credentials | General App with OAuth | Same as meetings | Video SDK App with SDK Key and Secret |

Meetings are what the skill calls the standard RTMS setup: a General App that authenticates with OAuth and listens for `meeting.rtms_started`.

Webinars follow the meeting setup with a different event name, and the app must add webinar scopes and webinar event subscriptions. Although the event name begins with `webinar`, the payload keeps the `meeting_uuid` field. The skill also cautions that only panelist streams are confirmed available in webinars and that attendee streams may not be individual.

Video SDK departs furthest at setup time. It needs a Video SDK App, whose SDK Key and Secret are used instead of an OAuth Client ID and Secret, and its payload identifies the stream's source by `session_id`. After the connection is made, however, the skill says the protocol is identical to the one used for meetings.